Calls that sessions make with the self-hosted Agent Proxy's own cloud identity can expose secrets, cloud credentials, or the machine the proxy runs on, and by default the proxy's blocks stop none of them. The real boundary is what the identity's Google Cloud roles or AWS permissions allow. On top of that, Claude Code's self-hosted Agent Proxy offers best-effort blocking for `aws_credentials` and `gcp_access_token` secrets file entries, with partial coverage of `gcp_id_token` entries. It turns on when you give a value to the environment variable `SELF_HOSTED_AGENT_PROXY_BLOCK_DANGEROUS_CLOUD_CALLS`.